An admin has a list of users already under a legal hold and needs their Claude sessions kept. The organization is moving to Claude Desktop on 3P, which runs Claude Desktop through a third-party cloud provider and stores conversation history, projects, and memory on each user's computer. A colleague suggests an old setting named `sessionRetentionHold`.

That setting has an end date: `sessionRetentionHold` stops working on December 17, 2026. The method to use in Claude Desktop on 3P is retention periods. For the users on hold, the admin sets all three to 3650 days:

- The chat retention period
- The Cowork retention period
- The Code retention period

Retention and legal hold belong to the decisions about data on devices, which are best settled before the pilot along with session export for device changes.